**My `ant` CLI is a few months old. Will it handle Claude API resources defined as files?** *A teammate says our agent setup can go through pull requests now.*

That depends on the version. The command your teammate means is `ant apply`, and it requires `ant` CLI version 1.30.0 or later. It reads files in your repository and creates or updates the matching Claude API resources. Six kinds are covered: agents, environments, skills, memory stores, deployments, and vaults. Because the definitions live next to your code, a change to an agent's prompt or an environment's settings goes through the same review as any other commit. Some features need a newer release: vault files need 1.34.0 or later, and a path under `multiagent.subagents.predefined_agents` or `multiagent.workflows.predefined_agents` needs 1.40.0 or later.